The refusal-fallback examples, also called the `fallbacks` examples, are runnable programs in the `examples/` directory of Anthropic's SDK repositories on GitHub. They appear in the Python, TypeScript, Java, Go, Ruby, C# and PHP repositories, which is every Anthropic SDK except Rust. Three topics are covered: registering middleware on the client side, fallback state, and the server-side `fallbacks` parameter.